**List all registered EFS buckets via API: which endpoint, and how does paging work?**

Call the Admin API endpoint `GET /v1/organizations/external_storage`. It lists your organization's customer-owned buckets for Enterprise Frontier Safeguards (EFS, in beta) as External Storage records, which are Anthropic's records of those buckets. Results come newest first, with 20 on each page by default. Passing `?limit=` raises the page size to as many as 1,000. For the following page, take the `next_page` value from the response and send it as `?page=`:

```
GET /v1/organizations/external_storage?limit=1000
GET /v1/organizations/external_storage?page=<next_page>
```